**Replacing a character-count guess in a transcript summarizer**

Members of a community radio station upload interview transcripts of any length for Claude to summarize. The app guesses at size by counting characters, and huge uploads occasionally produce a surprising bill.

The Claude API's token-counting endpoint makes a better ingestion gate. The app counts the input first, then decides what to do with an oversize payload: truncate it, summarize it, or route it to the Files API.

One limit matters if the app later adds server tools to its requests: the token-counting endpoint rejects requests that contain them. To measure such a request, send it as a real model call with `max_tokens: 1` and read the billed input from the usage meters, such as `input_tokens`. The call is tiny but paid, so whoever owns the spend should approve it like any other test run.